Task budgets, last-call messages and elapsed-time clocks on the Claude API share one model-dependent risk. All three are signals, meaning counts that the model can see and pace itself to. Some Claude models read harness text (text added by the application's agent code) as a possible prompt injection when it sits inside a tool result or comes straight after one. Since this differs by model, read the target model's migration guidance before adding any of the three.